A QA tester tries to add a made-up allergy record to a sandbox server through an agent and gets a 403 error. The tester is using mcp-server-fhir, the experimental FHIR connector in the anthropics/healthcare repository, whose write tools need a write scope. Those tools are `create_resource(type, body)` and `update_resource(type, id, body)`. Both are annotated `destructiveHint`, and both return 403 unless `connect()` was passed a write scope such as `user/*.cruds` through its `scope` argument. Connecting with such a scope is what the tester needs, and only against the sandbox, because the write tools should not be pointed at a production EHR.

Cleanup and extraction have limits too. The server has no DELETE, so it cannot remove the test record afterward. It also has no bulk export (`$export`): reads happen per resource and are scoped by the clinician's auth only.